To start up the Zoom Video SDK on Linux, the Zoom plugin's `video-sdk/linux` skill sets `domain` to `"https://zoom.us"`, turns `enableLog` on, supplies a `logFilePrefix`, uses `ZoomVideoSDKRawDataMemoryModeHeap` for the video, share and audio raw data memory modes, and sets `enableIndirectRawdata` to false. Those fields belong to `ZoomVideoSDKInitParams`. After `USING_ZOOM_VIDEO_SDK_NAMESPACE`, the SDK object is created and receives the parameters:

```cpp
IZoomVideoSDK* video_sdk_obj = CreateZoomVideoSDKObj();
ZoomVideoSDKErrors err = video_sdk_obj->initialize(init_params);
```

The call that applies them, returning a `ZoomVideoSDKErrors` value, is `initialize(init_params)`.